**Rejecting an unknown environment in a deploy command**

A Claude Code deploy command that should accept only dev, staging or prod can test its first argument, `$1`, with an inline bash line before acting:

```markdown
!`echo "$1" | grep -E "^(dev|staging|prod)$" || echo "INVALID"`
```

A value outside the three produces `INVALID`. The prompt then directs Claude to deploy if the environment is valid, and if it is not, to explain the valid environments and show the usage `/deploy [environment]`. In the command-development skill of the plugin-dev plugin, this example illustrates the pattern called argument validation.